Making purchases, sending messages in someone's name, accessing sensitive files, and taking other hard-to-undo actions are all work that a person should not hand to Claude on a schedule. The reason is that nobody is watching when the runs happen. This warning applies to scheduled tasks, the Claude Cowork feature that repeats described work at a chosen cadence.